`notifications/subscriptions/acknowledged` is the message that a Model Context Protocol (MCP) server MUST send first on a subscription opened with `subscriptions/listen`, according to specification version 2026-07-28. It carries the subscription's ID in `_meta` under `io.modelcontextprotocol/subscriptionId`. The server MUST NOT send any notification on that subscription ahead of it. On the stdio transport, where every subscription shares one channel, the ordering is defined per subscription ID, so messages that belong to other subscriptions MAY be interleaved before the acknowledgment.

```json
{
  "jsonrpc": "2.0",
  "method": "notifications/subscriptions/acknowledged",
  "params": {
    "_meta": {
      "io.modelcontextprotocol/subscriptionId": 1
    },
    "notifications": {
      "toolsListChanged": true,
      "resourceSubscriptions": ["file:///project/config.json"]
    }
  }
}
```